Letting a consumer describe a need in plain language, then find the item, compare it and purchase it, is the job of the shopping agents that large companies build with Claude. According to Anthropic, the builders include many of the largest retailers, marketplaces, e-commerce platforms and travel companies in the world. Among the enterprise customers with agents of this kind, Anthropic names Shopify and Priceline.